# Code review: an archive script for Claude Platform on AWS

The script under review should archive a Claude Managed Agents (beta) deployment, a configured instance of an agent, on Claude Platform on AWS. The submitted version reads:

```bash
curl https://api.anthropic.com/v1/deployments/$AGENT_ID/archive \
    -X POST \
    -H "Authorization: Bearer $ANTHROPIC_API_KEY"
```

**Comment 1: wrong identifier.** In `POST /v1/deployments/{deployment_id}/archive`, the path string must be the unique ID of the deployment, not of its agent. Prefixes in a sample deployment object tell them apart: `depl_` for the deployment, `agent_` for the agent, `env_` for the environment and `vlt_` for vaults. The agent ID sits in the nested `agent` field, shaped like `{"id": "agent_...", "type": "agent", "version": 1}`, so take the top-level `id` instead.

**Comment 2: wrong host and authentication.** The draft uses the direct Claude API host and key. On AWS the host is regional and the request is signed with SigV4.

**Comment 3: headers.** The endpoint accepts `anthropic-version` (string), `anthropic-beta` (array of AnthropicBeta values) and `anthropic-workspace-id` (string). All three are optional parameters, and the AWS form below sends all three.

Suggested replacement:

```bash
curl https://aws-external-anthropic.$AWS_REGION.api.aws/v1/deployments/$DEPLOYMENT_ID/archive \
    -X POST \
    -H 'anthropic-version: 2026-10-21' \
    -H 'anthropic-beta: managed-agents-2026-04-01' \
    --aws-sigv4 "aws:amz:$AWS_REGION:aws-external-anthropic" \
    --user "$AWS_ACCESS_KEY_ID:$AWS_SECRET_ACCESS_KEY" \
    -H "x-amz-security-token: $AWS_SESSION_TOKEN" \
    -H "anthropic-workspace-id: $ANTHROPIC_AWS_WORKSPACE_ID"
```

`AWS_REGION` appears twice, once in the hostname and once in the `--aws-sigv4` string. The access key pair goes to `--user`, while the session token has its own `x-amz-security-token` header.